Showing an image or a generated file inline in the claude-api skill's eval report takes two steps from the runner, the script that runs the Claude app on each case. First it saves the artifact as a separate sidecar file. Then it adds a reference whose location depends on direction: something fed into the app is referenced on the case's `results.jsonl` row, and something the app produced is referenced on the trace turn. In both locations the structured slot for this is called `attachments`.